**Q: Zoom IQ playlists: what scope, what endpoints?**

Two classic OAuth scopes apply, `iq_playlist:read` and `iq_playlist:read:admin`. The Zoom plugin in the anthropics/knowledge-work-plugins GitHub repository documents them in its `classic-scopes.md` reference, under the Zoom IQ group, and gives both the same description: "View all playlists information". Their API lists match too. Each covers Get a user's playlist, plus the entry Get a user's playlist [Deprecated], which is the deprecated version of that API. No other API is listed for either scope.